**Questions and Answers on skill-creator and Skill Triggering**

*Where is skill-creator found, and what is it for?*
It belongs to the financial-analysis vertical plugin in Anthropic's anthropics/financial-services GitHub repository. It gives guidance on creating effective skills and is meant for two situations: a user wants to make a new skill, or a user wants to update an existing one. In both cases the skill in question extends Claude's capabilities with specialized knowledge, workflows or tool integrations.

*How does it define a skill?*
Skills, it says, are modular, self-contained packages that provide specialized knowledge, workflows and tools. Its image for them is "onboarding guides" for specific domains or tasks. It credits them with turning Claude from a general-purpose agent into a specialized agent that has procedural knowledge no model can fully possess.

*What must a SKILL.md file contain?*
Two parts are required. One is YAML frontmatter, in which `name` and `description` are both mandatory fields. The other is a Markdown body with instructions and guidance for using the skill.

*Which part decides whether the skill gets used?*
According to skill-creator, `name` and `description` are the only fields Claude reads to determine when a skill is used. The guide therefore calls it very important that they describe, clearly and comprehensively, both what the skill is and when it should be used.

*When is the body read?*
The guide says the body is loaded only after the skill triggers, and it may not be loaded at all. A statement about when to use the skill belongs in the frontmatter for that reason.